One handler function in a veterinary clinic's scheduling backend has grown into a long chain of string comparisons, one for each thing that its agent can report. The developer would like to send related events to the same module without listing them all by hand.

The names in Claude Managed Agents (beta) make that grouping easy. Session event type strings follow the convention `{domain}.{action}`: the part before the dot is the domain, and the part after it is the action. In `user.message`, `system.message` and `agent.message`, the action is the same while the domain differs. In `session.status_idle` and `session.error`, the domain is shared. In Python:

```python
domain = event.type.split(".")[0]
```

The delta preview types `event_start` and `event_delta` contain no dot, so the router should handle those two before splitting.